**Why the answering model may not be the one you requested**

A developer streams a Claude API response, logs the model they asked for as the author, and later learns that a different model answered. This can happen because another model is able to take over while the response is still streaming. The mechanism responsible is server-side fallback, where the server moves a refused request to another model. Code that attributes streamed answers to a model should therefore find the model that actually answered. Claude Platform's example "Streaming a response with server-side fallback" shows how to do that and how to mark the takeover point.